`client.Beta.Vaults.Credentials.New` adds a credential to an existing vault, the store that holds MCP server credentials for Claude Managed Agents. In the Go SDK its arguments are the context, the vault ID as a positional argument, and `anthropic.BetaVaultCredentialNewParams`. Those params take `DisplayName`, wrapped in `anthropic.String`, and `Auth`, a union whose `OfMCPOAuth` variant describes an MCP OAuth credential. Below, `oauth` is a `*anthropic.BetaManagedAgentsMCPOAuthCreateParams` built earlier.

```go
credential, err := client.Beta.Vaults.Credentials.New(ctx, vault.ID, anthropic.BetaVaultCredentialNewParams{
    DisplayName: anthropic.String("Alice's Slack"),
    Auth: anthropic.BetaVaultCredentialNewParamsAuthUnion{
        OfMCPOAuth: oauth,
    },
})
```